**One missing tool definition, a whole capture of false breaks**

A capture from Claude Sonnet 5.5 declares six tools, and a tester deletes the web search entry so that no search runs during the replay. Every request now fails the Claude API's preserved-thinking check, which compares replayed thinking blocks with the conversation that produced them, tool set included. The break is labeled `tool_set_changed`, and it reflects the tester's edit rather than the application's behavior. The same goal is reached safely by keeping all six definitions and setting `tool_choice` to `none`, a field that the check does not compare.